One team deployed Claude Desktop to hundreds of users worldwide using its company's own LLM Gateway, without a heavy infrastructure build-out. The rollout was fast, went through the company's existing cloud environment, and needed no separate vendor contract. This account, published by Anthropic on June 22, 2026, comes from Sarang Oh, who is Analytics/AI Team Leader at Hanwha Solutions.